A developer has seen a batch job use a second agent to review each document. She now wants to copy the idea into her chemistry tutoring app, so that a checker agent grades every answer before the student sees it.

In Claude Managed Agents (beta), that review pattern belongs to dynamic workflow runs, where many agents process many items under a workflow the agent writes. It concerns a run's items and leaves the guidance for one-question-at-a-time agents unchanged: a tutor, support agent or document Q&A agent works out each answer itself. Extra checkers, voters or second model calls multiply the cost of every answer.

For accuracy, she gives the tutor the documents and tools it needs, tells it in its `system` prompt to check its own work before replying, and raises effort above the model's default with `model: {"id": ..., "effort": ...}`. A check in her own code that calls no model is fine.